A game studio hosts its own GitHub installation on a machine that staff can reach only from the office network. Lucía, the studio's IT lead, wants Claude to open pull requests there when designers report bugs in a channel, and she is checking whether the plan is feasible before promising it.

Claude Tag does work with GitHub Enterprise Server (GHES), the GitHub product her studio runs, but support depends on network reachability. An instance is supported when it can be reached from the public internet. A GHES host that sits on a private network and has no public address can't be connected to Claude Tag. As long as the studio's server stays private in that way, Lucía can't link it; an instance that is reachable from the public internet would qualify.